**Q: HealthEx in Claude: which plans, which countries, what does it cost?**

The HealthEx connector, which gives Claude access to your personal health records, is offered to users on Claude Pro, Max, and Ultra who are in the United States. Those users pay no additional charge for it, and HealthEx itself is currently free. As for the service behind the connector, HealthEx is a Patient-First Privacy platform. It follows the HIPAA Privacy Rule and is SOC2 compliant.